**Cyber status `active`, all three tiers `inactive`. Bug in the Claude API?**

No, that combination is valid on a beta user profile:

```json
"cyber": {
  "requirements": null,
  "status": "active",
  "tiers": {
    "a": { "status": "inactive" },
    "b": { "status": "inactive" },
    "c": { "status": "inactive" }
  }
}
```

The `programs.cyber.status` field, the profile's standing in Anthropic's Cyber Verification Program, is `active` in two cases: when at least one tier is `active`, or when the profile has the program's access to earlier models. That access is not a tier. A profile holding only that access reads `active` with every tier `inactive`, or with `tiers` set to `{}` on a response that does not report tiers. The `programs` object is absent under `user-profiles-2026-09-04` and earlier beta headers.